The S&P Global plugin's Sales/BD (business development) tear sheet reference says that its three starting queries are usually sufficient, and that they return rich results for well-known companies. It warns that Query 2 (strategy and earnings) and Query 3 (relationships and news) may be sparse when the company is smaller or private, and it adds "that's fine." The reason it gives is that the qualitative parts of the tear sheet still deliver value, because Claude's role is to synthesize whatever is available into useful framing.